**First running results carry no output**

A first running result, the `tool_result` with `status: "running"` that initially answers a slow call, isn't a place for output under async tools on the Claude Messages API. That rule settles one case after a left-out response. If the application omitted Claude's response from `messages`, the last `user` message holds the first running result, and the tool produces more output while still running, the block is left exactly as it is. The application doesn't send the new output yet. It keeps waiting and includes that output in the call's final result.